`claudeInChromeDefaultEnabled` is a Boolean global config key in Claude Code. When it is `true`, every interactive CLI session starts with Chrome integration on, just as it does when you pass `--chrome`, so the flag isn't needed each time. The key is unset by default. In that state Chrome integration is off and Claude Code can still offer to set it up. Put it in `~/.claude.json`, since Claude Code ignores it in `settings.json`.

```json
{
  "claudeInChromeDefaultEnabled": true
}
```